**Runbook: a nightly Ruby job whose summary stops after 20 seconds**

*The job.* Using the Anthropic Ruby SDK, it walks the paginated list of message batches one page at a time, then streams a summary from Claude.

```ruby
anthropic = Anthropic::Client.new(timeout: 20)

page = anthropic.messages.batches.list(limit: 20)
loop do
  page.data&.each { |batch| puts(batch.id) }
  break unless page.next_page?
  page = page.next_page
end

stream = anthropic.messages.stream(
  max_tokens: 1024,
  messages: [{role: "user", content: "Summarize tonight's run."}],
  model: Anthropic::Model::CLAUDE_OPUS_5_6
)
stream.text.each { |text| print(text) }
```

*Check the loop.* It is correct. `#next_page?` reports whether another page exists and `#next_page` fetches it. The pair gives finer control than the automatic iterator, `auto_paging_each`.

*Check the client.* `timeout: 20` is measured in seconds and becomes the default for every request from this client, replacing the 10 minutes that non-streaming requests otherwise get. A `timeout` on the client or in `request_options` also ends any stream that runs longer than the value, which explains the cutoff even while text is arriving.

*Fix.* Raise the client value, or remove it and set a limit on individual calls, for example `request_options: {timeout: 5}` on `anthropic.messages.create`.

*If the concern was a stalled stream.* The matching setting is `stream_idle_timeout`. Left alone, a stream that has begun fails once 5 minutes pass with no data. Give the option a number of seconds, or `nil` for no limit, on the client or in `request_options`.

*If the logs show `Anthropic::Errors::APITimeoutError`.* The SDK raises this class on timeout. Timed-out requests are retried by default, so a slow request can hold the job longer than one `timeout` period.